Screen reader mode in Claude Code always uses the classic renderer, with one exception: attached background sessions still render fullscreen. In any other screen reader session, the `/tui fullscreen` command, which normally switches the CLI to the fullscreen rendering research preview, doesn't switch. Claude Code prints an explanation in its place, and the saved `tui` setting, which records your renderer choice, stays as it was.